`expiresInSeconds(86400L)` combined with `expiresAt()` lets Anthropic Java SDK code upload a one-day file to the Claude Files API and then print its expiry. The number 86,400 is one day in seconds, counted from the upload. `id()` returns the file's ID and `expiresAt()` returns an `Optional`. The call uses no beta header (SDK 2.56.0 or later). Deletion is not guaranteed by the expiry.

```java
FileMetadata temporary = client.files().upload(
    FileUploadParams.builder()
        .file(Paths.get("/path/to/doc.pdf"))
        .expiresInSeconds(86400L)
        .build());
System.out.println(temporary.id() + " " + temporary.expiresAt());
```